**I've always used `param.Override` to replay stored JSON with the Anthropic Go SDK. Still the recommended way?**

For rebuilding request parameters from raw JSON, `param.SetJSON` is the preferred choice, provided you are on SDK v1.20.0 or later, which it requires. `param.Override[T](any)` is the more general function, meant for sending any custom value in place of a struct. `param.SetJSON` has two advantages for replaying JSON: you don't write out the type parameter, and the call states plainly that you intend a round trip.

```go
var params anthropic.MessageNewParams
if err := params.UnmarshalJSON(b); err != nil { // b is the stored JSON
	panic(err)
}
param.SetJSON(b, &params)
```